**`inferenceMaxTokensPerWindow` in Claude Desktop v19.9903.0**

`inferenceMaxTokensPerWindow` is a Claude Desktop managed configuration key for the maximum tokens per window. Release v19.9903.0, dated 2026-12-10, changed what the key counts. From that release, it counted all output of each model call made while Claude is working. Calls made by subagents were part of that count as well.